**What replacing the server API key leaves running**

Suppose an engineer who held the server API key of your self-hosted Claude Managed Agents server leaves, and you replace the key that afternoon. Scheduled deployments, which start a new agent session at set times, are unaffected: those created with the old key keep running after the replacement.

These deployments deserve attention because of the access they carry. The credential used at creation decides what runs can reach. A deployment made with the server API key runs with an administrator's access. One made with a person's sign-in acts as that person with only the default access of the `user` role, and the person's being an administrator doesn't widen it. The key-created group is therefore the more privileged one.

**Finding them.** List scheduled deployments and filter by creator with the `created_by_ids[]` query parameter. For deployments created with the key, the subject is the word `server`:

```
created_by_ids[]=server
```

For a person, the value is their subject, percent-encoded. A subject of `team|4821` becomes:

```
created_by_ids[]=team%7C4821
```

In either case, send two betas with the request:

```
managed-agents-2026-04-01
self-hosted-2026-12-01
```

Unless both are present, your server lists everyone's deployments. A response that includes several people's schedules is a cue to check the betas before acting on it.

**Reviewing them.** Go through the deployments returned for `server` and decide for each whether the team still wants that work done with an administrator's access.

Self-hosted Claude Managed Agents is available by request through your Anthropic account team.